Imagine that a file-deletion tool turns out to be dangerous while hundreds of Claude agent sessions are open. Dropping it only from new sessions leaves the open ones exposed, while editing their `tools` list counts as a history change under the preserved-thinking prefix check. The way through is to append: the safety change goes at the end of each running conversation, and new conversations get the updated definitions. For a rule that has been tightened for safety, append a system message. For the withdrawn tool, append a `tool_removal` block.